Pricing prompt cache writes on the Claude API means telling 5-minute writes from 1-hour writes. When a response provides that breakdown by time to live, it sits in `usage.cache_creation`, under `ephemeral_5m_input_tokens` and `ephemeral_1h_input_tokens`. When it is missing, use the total in `usage.cache_creation_input_tokens`. The Claude Cookbook's Python cost notebook counts the total as 5-minute writes, with `w5m` and `w1h` holding the two split counts:

```python
if not (w5m or w1h):
    w5m = usage.cache_creation_input_tokens or 0
```